**Do channel instructions replace workspace instructions in Claude Tag?**

*Q: My mental model: workspace settings are the fallback and a channel's value wins. So if I give a channel its own instructions for Claude, the workspace instructions disappear there?*

A: Your model fits the other settings but not instructions. In general, a Claude Tag setting that you change on a Slack workspace applies in every channel that doesn't set its own value. Instructions work differently: a channel adds its own to the workspace's, so the workspace text still applies alongside the channel text. A channel therefore doesn't need to repeat what the workspace instructions already say. You can change both levels through the Claude Tag API, which is in beta for Claude Enterprise organizations only.